**Seeing the Plugins created under an organization**

Plugins under an organization can sit in two kinds of places: the plugin marketplaces that belong to the organization and the personal plugin marketplaces of its members. A single Claude API request lists Plugins from both, with the newest at the top. That request is a GET on the collection path, and the operation's name is List Plugins:

```
GET /v1/organizations/plugins
```